Agents at a 3D printing bureau slice large model files all day, and the host's disk alert has just fired. An engineer is about to paste a one-line cleanup found online that wipes unused Docker volumes.

On Docker Compose, self-hosted Claude Managed Agents puts each session's `/workspace` volume on the same disk as the database. The volumes have no size limit, so they can fill the disk and stop the database. The alert deserves action, beginning with a look at each volume's size:

```bash
docker system df -v
```

The one-liner is the dangerous part. Never run `docker volume prune --all` on the Docker host. A sandbox stops when its session is idle, so a live session can be between turns with nothing running, and that command deletes its files. The engineer keeps monitoring the disk and frees space when it runs low, without that command.